# Design note: what a dev container does and does not protect when Claude Code runs in it

**Context.** A development container (dev container) gives each engineer the same isolated environment. With Claude Code installed there, the commands Claude issues execute in the container and not on the engineer's host machine.

**What is inside the boundary.** Claude Code shares the container with the integrated terminal, the language servers and the build tools, so it works with the very files, dependencies and tools that the project's toolchain uses. Engineers keep browsing and editing in their editor as they normally would.

**What crosses the boundary.** The host repository is bind-mounted into the container as the workspace. Edits to project files therefore appear in the local repository as work proceeds.

**Limits of the isolation.** The protection is substantial but not complete. When Claude Code is started with `--dangerously-skip-permissions`, the container does not prevent a malicious project from exfiltrating anything that can be reached from inside. The Claude Code credentials kept in `~/.claude` are among the things exposed in that case.

**Practices that follow.**

1. Develop in a dev container only with trusted repositories.
2. Monitor Claude's activities while it works.
3. Keep host secrets out of the container's mounts. `~/.ssh` and cloud credential files are the typical examples to avoid, since mounting them makes them accessible inside the container.
4. Where the container needs access to something, favor tokens that are scoped to the repository or that are short-lived.